Some social-media requests take several steps, such as setting up a content calendar, turning one piece into posts for multiple platforms, or running a campaign. When a user wants a workflow like that carried out through Antwork's MCP connector, the Antwork plugin for Claude has a router skill for the toolkit, and its name is simply `antwork`.